When Claude has to fill out a PDF form under Anthropic's `pdf` skill, the instruction is to read FORMS.md and follow what it says. For JavaScript libraries, advanced features or detailed examples, the place to look is REFERENCE.md. Essential operations with Python libraries and command-line tools are covered in the main file, which points to the other two. That main file is the skill's `SKILL.md`, headed "PDF Processing Guide", at `skills/pdf/SKILL.md` in the anthropics/skills GitHub repository.